Before writing any code, the developer of a genealogy service sketched a job queue, a worker pool and a scheduler to get an agent through four hundred scanned parish registers. Claude Managed Agents (beta) makes that layer unnecessary. With dynamic workflows, the agent writes a workflow and starts a run of it, which suits work with many pieces. The agent's `system` prompt needs a line saying when to start a run. The client drives nothing. It reads one session event stream and reacts to five event types, as in this Python outline:

```python
for event in stream:
    match event.type:
        case "workflow_run.created": ...       # note the run as open
        case "workflow_run.status_ended": ...  # note the run as closed
        case "agent.custom_tool_use" if event.evaluated_permission == "allow": ...  # run your tool, send the result
        case "session.status_idle": ...        # finished if end_turn and no run is open
        case "session.status_terminated": ...  # stop reading
```

The SDK sets the `managed-agents-2026-04-01` beta header by itself on `client.beta.sessions.*` calls.